An auto-parts catalog assistant began with US dealers only and is now adding the EU multi-region endpoint. Its maker uses Enterprise Frontier Safeguards (EFS) on Google Cloud, in beta (Preview), with its own optional Cloud KMS key, and wants the existing key to cover the new region too.

That works, but the grants made for the US don't carry over. The EFS key service has a different address per region, containing `ar-us`, `ar-eu` or `ar-global`, and needs two roles on the key for each region served. The US grants look like this:

```bash
gcloud kms keys add-iam-policy-binding KEY \
  --project=KEY_PROJECT_ID --keyring=KEY_RING --location=LOCATION \
  --member=serviceAccount:cmek-service@pinnacle-antfort-ar-us.iam.gserviceaccount.com \
  --role=roles/cloudkms.cryptoKeyEncrypterDecrypter

gcloud kms keys add-iam-policy-binding KEY \
  --project=KEY_PROJECT_ID --keyring=KEY_RING --location=LOCATION \
  --member=serviceAccount:cmek-service@pinnacle-antfort-ar-us.iam.gserviceaccount.com \
  --role=roles/cloudkms.viewer
```

For the EU region, the developer runs both commands again with `ar-eu` in place of `ar-us` in the `--member` address.